**Anthropic.Bedrock 0.14.0: OpenTelemetry tracing**

Version 0.14.0 (2026-10-14) of Anthropic.Bedrock, the Amazon Bedrock package of the Anthropic C# SDK, added native support for OpenTelemetry tracing to the client. The SDK's spans reach your tracer provider once you add the SDK's source to it. The source name, including its trailing asterisk, is:

```
com.anthropic.sdk.csharp*
```